"Extracting structured JSON using Claude and tool use" is a Claude Cookbook recipe, published April 3, 2024, written with the Anthropic Python SDK. Its technique is to define a custom tool whose `input_schema` describes the output shape the application wants. The arguments Claude supplies when it calls that tool are the structured JSON, which is easy to parse and use in an application. The recipe applies this to tasks such as sentiment analysis, text classification and characteristic extraction.

```python
tools = [
    {
        "name": "print_all_characteristics",
        "description": "Prints all characteristics which are provided.",
        "input_schema": {"type": "object", "additionalProperties": True},
    }
]
```